Lessons at a music school last 30, 45 or 60 minutes. The booking site has Claude read parents' messages and return a length, and its first schema is turned away:

```json
{ "type": "integer", "minimum": 30, "maximum": 60, "multipleOf": 15 }
```

Structured outputs, the Claude API feature that fits a JSON response to your schema, have no way to express numeric bounds or multiples. `minimum`, `maximum`, `multipleOf` and similar numerical constraints each draw a 400 error. With only three valid lengths, the school can list them, since `enum` takes numbers and is matched exactly:

```json
{ "type": "integer", "enum": [30, 45, 60] }
```

For a range too wide to list, drop the constraint and test the number after it arrives. Most SDK helpers can also transform a schema that contains unsupported constraints. Some rules differ on Claude 5.5 and earlier models.